`GET /v1/organizations/usage_report/messages` and `GET /v1/organizations/cost_report` are the legacy usage and cost reports of the Claude Admin API. They have no date floor, which makes them the right choice for dates before 2026-01-01 or more than 456 days back. Availability varies by platform. Console organizations have both reports, Claude Models on Google Cloud (Anthropic managed) has only the usage report, and Claude Platform on AWS has neither.